**Q: Beginner here, a bit confused. Sometimes I see `system="some text"` and sometimes `system=[{...}]` with brackets in Claude API Python code. Is one of them wrong?**

Both are valid. The `system` parameter of `client.messages.create`, which holds the system prompt, accepts either a plain string or a list of text blocks.

You'll often notice the difference around prompt caching, the feature that caches large context to cut costs. Automatic caching sets `cache_control` at the top level of the request, so `system` can remain a string. Manual caching attaches `cache_control` to a particular block, and a string has nowhere to hold that key, so the list form is used.

```python
# String form, paired with automatic caching
cache_control={"type": "ephemeral"},
system="You are an expert on this large document...",

# List form, for manual caching
system=[{"type": "text",
         "text": "You are an expert on this large document...",
         "cache_control": {"type": "ephemeral"}}],
```